**Q: Plan: rerun `az keyvault key create` with our current CMEK key's name but `--kty oct-HSM`, upgrading it from RSA. Any problem?**

Yes, don't run it. In Azure Key Vault, reusing a key name adds a new version to the existing key, so your command would put an AES version on the RSA key that Claude already uses as its customer-managed encryption key (CMEK). You should not add an AES version to an RSA key that is in use for CMEK, because moving an existing key to AES isn't currently supported.

Anthropic's strong recommendation for 256-bit AES applies to new keys. RSA keys of 3072 bits or larger are supported for CMEK.